**Q: My GC will be reading one of these feature risk assessments from the Product Counsel plugin next week. How is the document laid out?**

An assessment from the `feature-risk-assessment` skill, part of the `product-legal` plugin in Anthropic's claude-for-legal repository, has six parts in this order:

1. What we're assessing
2. The risks
3. Regulatory landscape (if relevant)
4. Precedent (if any)
5. Options
6. Recommendation

The opening part is a single paragraph that says what the feature does, what is new about it, and why it was escalated to a full assessment. Parts three and four are conditional: the regulatory landscape appears only when a regulator is actively interested in the space, and precedent appears when there is any to discuss.